The inventory-planner skill in Anthropic's Small Business plugin specifies how a seasonally adjusted line is reported. It shows the unadjusted 28-day velocity, the seasonal factor with its basis, the adjusted sizing rate, units on hand with days of cover at the seasonal rate, and a status. The skill's example:

```
Compressor, 3-ton                SKU CMP-3T
  Current velocity   0.4/day (28d)
  Seasonal           1.9x — June ran 1.9x the spring rate last year
  Sizing at          0.76/day
  On hand            11 units, 14 days of cover at the seasonal rate
  Status             ORDER NOW
```

Showing both rates makes the adjustment reviewable before the purchase order goes out.